Operating leases and finance leases both put right-of-use assets and lease liabilities on the balance sheet under ASC 842. Under ASC 350, goodwill gets an annual impairment test and no amortization. Two asset lines are reported net: accounts receivable after the allowance for credit losses (ASC 326), and property and equipment after accumulated depreciation. This treatment is set out in the balance sheet reference of the financial-statements skill, within the finance plugin of Anthropic's anthropics/knowledge-work-plugins repository.